# Troubleshooting: "Did my memory store delete work, and can I reverse it?"

**Applies to:** the Claude API's beta Delete a Memory Store endpoint on Amazon Bedrock, `DELETE /anthropic/v1/memory_stores/{memory_store_id}`.

### How do I tell that the delete succeeded?

Read the status and the body. Success is a 200 response carrying a `BetaManagedAgentsDeletedMemoryStore` object, the endpoint's confirmation that a `memory_store` was deleted. The JSON has the fields `id`, `memory_store_id` and `type`:

```json
{
  "id": "id",
  "memory_store_id": "memory_store_id",
  "type": "memory_store_deleted"
}
```

The `id` and `memory_store_id` values shown here are placeholders. A script that needs a programmatic check can test that the status is 200 and that `type` equals `"memory_store_deleted"`.

### I deleted the wrong store. Can I undo it?

No. Deleting a memory store on Amazon Bedrock can't be undone. Once the confirmation object arrives, the deletion is final.

### Can another store take over the old ID so that my references keep working?

It can't. No other memory store is able to take the ID of a deleted one. Any configuration or code that still holds the old ID has to be updated to point somewhere else.

### How do I avoid removing the wrong store next time?

The store that gets deleted is the one named by the single path parameter, `memory_store_id`, a string in the form `memstore_...`. Compare that value against the store you mean to remove before sending the DELETE request.